An email-sorting service tags thousands of short messages and wants no reasoning step for that job. Its engineers keep a spreadsheet of which Claude models allow this, and it goes stale.

The Models API answers that question directly: it can be used to check which models can run without thinking. The check matters because thinking configuration in the Claude API differs per model, so one model's settings should not be assumed to carry over to another.

The same caution applies if the team later shows reasoning in a review screen. Thinking has display options, which come with their own beta headers and streaming behavior, and which models write progress updates also varies. The per-model configuration, the Models API check, the display options and the link between thinking and effort are all described at `https://platform.claude.com/docs/en/build-with-claude/thinking.md`.